Whether a historical source appears on the student page depends on whether it can be reproduced. Photographs, images, political cartoons and copyrighted texts stay off it; the lesson plan only names them, giving title, citation and where to find them. Pre-1929 and government texts get a public-domain excerpt, sized to the analysis, along with title, author, date and origin. Those go in a `source_card` block under `shared.source_a` or `shared.source_b` in `lesson.json`, as set out by Anthropic's `k12-lesson-plan-creation` skill for social studies.